The advisor tool in Claude, as described by Clara Park, a software engineer on Sendbird's AI/ML team working on Delight.ai, pairs a faster, cheaper model with Opus. The cheaper model handles the work from start to finish. When it runs into something too complex to figure out on its own, it pauses, consults Opus, receives a plan or a correction, and then keeps going. Park summed up the division of labor in her interview with Anthropic: "Opus only steps in at the hard moments, not for every response."